`client.beta.environments.work.stop` maps to StopWork in the Python and TypeScript SDKs for Claude Managed Agents (beta). It applies to self-hosted environments (`type: "self_hosted"`) and stops a work item that has been claimed. The path carries both the environment ID and the work ID, and the endpoint uses `x-api-key` authentication.

```http
POST /v1/environments/{environment_id}/work/{work_id}/stop
anthropic-version: 2026-10-21
anthropic-beta: managed-agents-2026-04-01
x-api-key: <key>
```